**Two decisions for a deterministic step**

An Agent Skill author facing a deterministic step, such as validating a form, makes two choices. The first is who writes the code: the author should supply it in advance and not ask Claude to generate it. The second is how the instructions mention a script. If Claude should study the logic, they say "See `analyze_form.py` for the extraction algorithm". If Claude should execute it, they say "Run `analyze_form.py` to extract fields". For the validation step, the prewritten file would be a script like `validate_form.py`.